**Request review: a first message to Claude Tag**

A new teammate drafted the message below for Claude Tag, which is Claude working in a Slack workspace. It was to be posted in the public channel `#ops`.

```text
@Claude read the whole history of #design-review, add what the private leads channel decided, use the doc I linked, and then tidy up my sidebar.
```

**"Read the whole history of #design-review."** That channel is public, but Claude hasn't been added to it. Claude can search it by keyword, as a person searches Slack, and a full history becomes readable only once Claude is added there. Either name the keywords to look for or run `/invite @Claude` in that channel's message box.

**"What the private leads channel decided."** This fails from `#ops`. Private channels and DMs are readable only from inside them. Even after Claude is added to the leads channel and can work there, that channel remains unreadable from every other channel or DM.

**"Use the doc I linked."** This part may work. The quickest way to learn whether it does in `#ops` is to send `@Claude can you read the doc I just linked?` first. The answer is a yes or "that site isn't allowed here."

**"Tidy up my sidebar."** Claude can't see it. Slack keeps personal account settings away from apps, and that covers the sidebar, notification preferences, channel membership, and DMs between the user and other people. The teammate can paste or screenshot the channel list, ask Claude to propose a scheme, and then make the changes personally.